**Usage credit refund policy**

Usage credit purchases on paid Claude plans (Pro, Max, and Ultra) are non-refundable, except where local law requires a refund or in cases of fraud. Credits bought directly from Anthropic are also refunded in four account events: upgrading to Team in place, moving a personal account to an organization, closing the account with the Start fresh option, and the account closing at a domain claim deadline. Credits that have already been used are never refunded. Usage credits are the pay-as-you-go balance for work beyond included limits.